**Can I skip the images and helper files when auditing an Agent Skill from an unknown author? It's a big bundle.**

Skipping them leaves the audit incomplete. An Agent Skill is `SKILL.md` plus whatever resources ship with it, and the review has to cover all of it: `SKILL.md`, scripts, images and other resources. In each file, look for unusual patterns such as these:

- network calls you wouldn't expect
- unusual file access patterns
- operations that don't match the Skill's stated purpose

Since the author is unknown, the Skill is outside the trusted sources, which are Skills you created or obtained from Anthropic. If you must use it anyway, exercise extreme caution and finish the thorough audit before Claude uses the Skill, not afterward.